# Questions and answers: MCP tool calls that end with no result in Claude Code

**A non-interactive run says a tool "timed out" and that the server asked a question. What happened?**
The MCP server used elicitation, meaning it requested input during the tool call, and the call's time limit expired before anything answered. Claude Code reports that `The server asked the user a question, and no answer came before the time limit.`

**What can answer the server in a non-interactive run?**
An `Elicitation` hook can respond to the server's requests. A TypeScript Agent SDK application has the `onElicitation` callback, which must deliver its answer before the limit is reached.

**Can I answer it personally?**
Yes. Start the task in an interactive session, where you can fill in the server's dialog yourself.

**The answer arrives, but too late. Can the limit be extended?**
Set a larger `timeout` in that server's configuration entry. The value counts milliseconds, and ten minutes is written as follows:

```text
"timeout": 600000
```

**Is `connection closed before the tool call was answered` the same problem?**
No. That message concerns a call to an HTTP MCP server or a claude.ai connector whose connection dropped before the server replied. Claude Code can't determine whether the tool ran, so a retry might perform the action again and, for example, open a duplicate issue. Confirm in the service that the tool acts on whether the action took place before anything is rerun.